**Q: Suppose someone reports a vulnerability in an MCP extension. Can anyone actually pull it, or is a Stable extension untouchable until the next protocol revision?**

It can be archived. SEP-3392 (Extension Lifecycle, created 2026-09-25) keeps with the Model Context Protocol's Core Maintainers the authority to archive an extension at any stage, whether Experimental, Beta or Stable. A reported vulnerability is the example the SEP gives for using that authority. The rule that a Stable extension's specification changes only with a core protocol revision does not remove it. The power also covers Experimental and Beta extensions, which iterate without Core Maintainer review, and the SEP lists it as one of its security controls.